**Worked example: one lab on the Claude Team plan for scientists**

Consider a hypothetical principal investigator at a university who leads a lab and wants Claude for a group of eight people. The relevant offer is the Claude Team plan for scientists, which Anthropic announced on Aug 27, 2026, when it opened 10,000 free or discounted seats for one year so that people who run labs could give Claude to their whole team.

**Does she qualify?** The plan requires the applicant to be a principal investigator or equivalent at an academic or nonprofit research institution. She is a principal investigator, and a university is an academic institution, so she meets both parts of the requirement.

**When can her researchers join?** She has to be verified first. Once that is done, she can add the researchers in her lab.

**What would it cost?** A verified lab pays nothing for Standard seats. Premium seats, which carry 5x usage limits, are $15 per month. Suppose the group takes six Standard seats and two Premium seats:

- Six Standard seats cost $0 per month.
- Two Premium seats cost 2 × $15, or $30 per month.

The monthly total is $30, which comes to $360 over the twelve months of the one-year offer. Had all eight people used Standard seats, the lab would have paid nothing for the year, and had all eight used Premium seats, the monthly cost would have been $120.